**Q: I was about to export my Claude API key on the box that runs my Managed Agents self-hosted worker, so everything's in one place. Any reason not to?**

Don't put it there. In a Claude Managed Agents self-hosted sandbox (beta), the agent's tool calls execute on the worker host, so they could read a Claude API key stored on that machine.

Keep the API key on your own machine instead, install the `ant` CLI or an SDK there, and use it to create sessions and read queue stats. The worker doesn't need the API key: on the Claude API it authenticates to its queue with a separate environment key, which you generate in the Claude Console and export on the worker host as `ANTHROPIC_ENVIRONMENT_KEY`.